**Reusing the cached prompt prefix in Claude Code workflow fan-outs**

When a workflow fans out to several sibling agents whose prompts share a prefix, the later agents can read that prefix from the cache instead of re-paying for it. Claude Code made this possible in version 2.1.229, released August 12, 2026, by staggering those same-prefix siblings. To turn the staggering off, set `CLAUDE_CODE_WORKFLOW_PREFIX_STAGGER_MS=0`.